**Q: When writing cases with `/author-commerce-evals`, I should prefer a checkable field over a rubric whenever one can settle the outcome. Am I reading that correctly?**

Yes. That is one of the authoring rules in this commerce-builder Claude Code plugin command (anthropics/commerce-agents): use an `expected` field, such as `cart_contains` or `never_calls`, wherever a field can decide it. When you do write a `rubric`, its PASS and FAIL wordings must be such that both cannot hold. Three other rules apply. Use real ids only. For each behavior you pin, write one case where that behavior would be wrong. And for every case, ask what a lazy agent would do and pin against it.